**The Archil EDGAR demo**

The Archil EDGAR demo lives at `managed-agents/self-hosted-sandboxes/archil/` in the GitHub repository anthropics/claude-quickstarts. It runs managed-agent sessions inside Archil persistent sandboxes and mounts the whole SEC EDGAR insider-filing history as a directory. Given a company or a person, an analyst agent works on that data in place. It maps the insiders, their roles and trades over time, and the other companies those people file at. Each subject gets its own analyst. All of the analysts read one shared disk, and each writes its report back to that disk.